A shell loop that fetched channel pages one at a time has grown fragile, and a developer at a podcast network is porting it to Python.

The Claude Tag API (beta, Claude Enterprise organizations only) needs manual paging only with cURL or the `ant` CLI's `--format raw`. Otherwise the CLI and the SDK's auto-paginating iterator fetch further pages themselves, which means `limit` sets the page size without capping the total. This Python SDK code walks every channel of one workspace:

```python
import anthropic

client = anthropic.Anthropic()

channels = client.beta.organization.claude_tag.slack_channels.list(
    slack_workspace_id="T01ABCD2EFG"
)

for channel in channels:
    print(f"{channel.id}: {channel.slack.channel_id}")
```

The `slack_workspace_id` value here is Slack's own workspace ID. Each printed line pairs the API's `slch_` channel ID with Slack's channel ID. The key in `ANTHROPIC_API_KEY` is an Enterprise Admin API key with the `read:claude_tag` scope.